A sales team's outbound work runs from assembling a list of targets, through adding verified emails and phone numbers to each contact and writing personalized sequences, to getting the results back into its CRM (customer relationship management system). Covering that whole chain from within Claude is the purpose that the Claude marketplace listing gives for the Unify plugin, which users connect to Claude.